Knowing when Claude uses an ordinary tool is enough to know when it uses one hosted by an outside company, because the triggering behavior is identical once the connection is in place. An application that mixes its other tools with tools attached through the Claude API's MCP connector has a single triggering behavior to reason about. The attached ones, served by third-party servers over the MCP protocol, are remote MCP tools.